`node` and `bun` are interchangeable runtimes for the Claude API skill's eval scripts. `runner-scaffold.mjs`, `build-report.mjs` and `build-report-lite.mjs` all run with whichever of the two is on PATH. When a project has neither, which is common for Python-only projects, the user is not asked to install one for the eval runner. The runner is written in the project's own language instead, keeping the scaffold's output files and properties.